Some tasks outgrow what a single context window can coordinate. The answer offered by dynamic workflows is to move the plan out of the model's context and into a deterministic script: Claude writes JavaScript that orchestrates the task, and a runtime runs it in the background over many parallel subagents. Where the plan lives is the distinction drawn between subagents and workflows. The Claude Cookbooks cover triggering these workflows from the Claude Agent SDK in `08_Dynamic_workflows.ipynb`, recipe 08, "Orchestrate Subagents at Scale with Dynamic Workflows."